**Q: I was browsing Anthropic's sandbox-runtime repo and found a folder of AWS signing test data. Did Anthropic write those test cases itself?**

No, they come from the official AWS Signature Version 4 test suite, called `aws-sig-v4-test-suite`. The Anthropic Sandbox Runtime (srt) repository, anthropics/sandbox-runtime, keeps a subset of that suite in `test/fixtures/aws-sigv4-suite`. The files are vendored, meaning they were copied into the repository from another project. In this case the origin is the copy shipped in boto/botocore, at `tests/unit/auth/aws4_testsuite`. They are under the Apache License 2.0, and the fixtures' README points to NOTICE for the details. Only part of the official suite is included, so the folder is not a complete copy.